# How to manage memory and frame rate for raw Zoom video on Linux

These steps follow the Linux Video SDK guide in the Zoom plugin, part of Anthropic's knowledge-work-plugins repository. They apply to apps that receive `YUVRawDataI420` objects, the SDK's uncompressed YUV420 frames, in the `onRawDataFrameReceived` callback.

**Step 1. Select heap mode at initialization.** The guide marks this as critical: YUV frames can be large, so memory must be managed carefully, and its summary says always to use heap mode. Set it for video and for share data.

```cpp
init_params.videoRawDataMemoryMode = ZoomVideoSDKRawDataMemoryModeHeap;
init_params.shareRawDataMemoryMode = ZoomVideoSDKRawDataMemoryModeHeap;
```

**Step 2. Use reference counting for asynchronous work.** Ask the frame whether it accepts a reference with `CanAddRef()`, take one with `AddRef()`, and queue the frame for background processing. The matching `Release()` call comes later, once processing is finished.

```cpp
void onRawDataFrameReceived(YUVRawDataI420* data) override {
    if (data->CanAddRef()) {
        data->AddRef();
        
        // Queue for background processing
        processing_queue_.push(data);
        
        // Later, after processing
        data->Release();
    }
}
```

The snippet prints `Release()` in the same block, but its comment places the call after processing.

**Step 3. Skip frames that arrive too soon.** The example class `ThrottledRenderer` stores the time of the last rendered frame with `std::chrono::steady_clock` and sets `target_fps_` to 30. A frame that arrives sooner than `1000 / target_fps_` milliseconds after the last rendered one is dropped.

```cpp
auto now = std::chrono::steady_clock::now();
auto elapsed = std::chrono::duration_cast<std::chrono::milliseconds>(now - last_frame_);

// Throttle to target FPS
if (elapsed.count() < (1000 / target_fps_)) {
    return;  // Skip frame
}

last_frame_ = now;
RenderFrame(data);
```

The timestamp `last_frame_` is updated only when a frame is actually rendered.